**Q: One of our articles is pretty stale. I was going to paste a disclaimer at the top of the text, but then it could show up as a cited passage, right? Any cleaner way?**

Put the warning in the document's `context` field, which the Claude API citations feature provides for information that Claude can use to inform its response but that is not cited. The Claude Cookbook's citations notebook, which uses `claude-sonnet-5-5`, does this with a loyalty program article (Python, `data` shortened):

```python
document = {
    "type": "document",
    "source": {
        "type": "text",
        "media_type": "text/plain",
        "data": "Points expire 12 months after they are earned.",
    },
    "title": "Loyalty Program Details",
    "context": "WARNING: This article has not been updated in 12 months. Content may be out of date. Be sure to inform the user this content may be incorrect after providing guidance.",
    "citations": {"enabled": True},
}
```

The article text stays citable, and the warning does not.